Input at $8 USD and output at $40 USD per million tokens is a step up from the $5 and $25 charged for Claude Opus 5, while prompt cache reads get cheaper, at $0.20 per million versus $0.50 for Claude Opus 5. Those are the rates of Claude Fable 5.2. Fast mode raises them to $16 input and $80 output per million tokens, against $10 and $50 for Claude Opus 5 in fast mode. The $16 and $80 figures also apply to Claude Mythos 5.2 in fast mode on the Claude API.